The action items with the earliest deadline come from 1099 preparation, so that work goes ahead of the quarterly estimate whenever both are requested. The estimate is also meant to arrive with its origin stated: Claude is instructed to note that it rests on closed books through a given date, such as June 30, and not on the raw register. Both instructions appear in tax-prep, a skill of the small-business plugin in Anthropic's knowledge-work-plugins repository.